Ninety days of sales is the window used to build a 30-day content brief, and a business with less than 90 days of records has its full history used instead. The fields extracted are product or service name, date sold, revenue and quantity. The user picks where they come from among the authenticated QuickBooks, PayPal or Square connectors. These rules define the data pull in the content-strategy skill of Anthropic's Small Business plugin.